**Q: I've written safety sections for years and I'm curious which safeguards Anthropic's clinical-trial-protocol skill expects a draft protocol to mention.**

The skill, from the anthropics/healthcare repository, lists two groups under Risk Minimization Strategies in the protocol's risk/benefit assessment.

Six measures reduce risk: patient selection through eligibility criteria, dose selection from prior data, frequent monitoring per the SoA (the protocol's schedule of visits and procedures), stopping rules, trained staff, and oversight by a DSMB (data and safety monitoring board).

Four items protect participants: informed consent, voluntary participation, withdrawal rights and confidentiality. Claude is told to cover this material in about 20 lines, directly after the passage that weighs risks against benefits.